**Can I bring an AWS KMS key to EFS when Claude runs through Google Cloud?**

*We use Claude Models on Google Cloud (Anthropic managed), but historically our keys have lived in AWS. I assumed a key is a key.*

On that platform, plan for Google Cloud on both counts. With Enterprise Frontier Safeguards (EFS, in beta) on Claude Models on Google Cloud (Anthropic managed), customer-managed encryption keys, also called CMEK, are held in Google Cloud KMS. The customer-owned bucket that EFS writes to is in Google Cloud Storage. So the key you set up for this workspace is a Google Cloud KMS key. AWS KMS is the key service used on a different platform, Claude Platform on AWS.